To have async tools switched on for a Claude Managed Agents (beta) session, a Java application includes the setting in the request that creates the session. The method for it on `SessionCreateParams.builder()` is `.asyncTools(...)`. Its argument is an instance of `BetaManagedAgentsSessionAsyncToolsEnabledParams`, a class in the `com.anthropic.models.beta.sessions` package that is built here without any fields.

```java
var asyncTools = BetaManagedAgentsSessionAsyncToolsEnabledParams.builder().build();

// agent and environment already exist
var session = client.beta().sessions().create(SessionCreateParams.builder()
    .agent(agent.id())
    .environmentId(environment.id())
    .asyncTools(asyncTools)
    .title("Quickstart session")
    .build());
```